Researchers at a biotech startup send Noor, their research-computing lead, three complaints about the standalone Claude Science desktop app: one about what it remembers, one about a home-built data connection, and one about a skill a colleague wrote. Noor wants to match each to a possible settings change. The Claude Compliance API reports the three settings separately. In the feed at `GET /v1/compliance/activities`, a `ClaudeOrganizationSettingsUpdated` activity lists them in `updates` under these types: `claude_science_memory_enabled` for the memory setting, `claude_science_custom_connectors_enabled` for the custom connectors setting, and `claude_science_custom_skills_enabled` for the custom skills setting.

```json
{"type": "claude_science_custom_skills_enabled", "previous_value": true, "current_value": false}
```

All three types carry an optional `previous_value` and `current_value`, each a boolean or null, so one parsing routine handles the whole group.